**Embedding text with Voyage AI without a client library**

When you want `voyage-4` embeddings (numerical vectors representing text) and no Python or TypeScript client is involved, an HTTP request is enough. Put the texts, model name and input type in a JSON body:

```json
{"input": ["Sample text 1", "Sample text 2"], "model": "voyage-4", "input_type": "document"}
```

Declare the format with `Content-Type: application/json`, and authenticate with `Authorization: Bearer $VOYAGE_API_KEY`, using your MongoDB Atlas model API key as the bearer token. The receiving service is the Atlas Embedding and Reranking API, reached at `https://ai.mongodb.com/v1/embeddings` unless the key is scoped to a geography with its own endpoint.